**Forum thread: "I want one big answer from Claude, not a stream of events"**

*Question.* My nightly job asks `claude-opus-5-6` for a very long analysis through the Claude Messages API and saves the result. I plan to set `max_tokens` to 128000. Nothing is displayed live. Can I avoid writing an event loop? We use Python now, with TypeScript, Ruby and Rust versions planned.

*Accepted answer.* You have to stream, but you don't have to handle events. With large `max_tokens` values, the Anthropic SDK requires streaming to avoid HTTP timeouts. The streaming call keeps the connection alive with server-sent events, and a message-accumulation helper folds those events into a full `Message`, identical to what `client.messages.create()` returns. In the Python SDK:

```python
client = anthropic.Anthropic()

with client.messages.stream(
    max_tokens=128000,
    messages=[{"role": "user", "content": "Write a detailed analysis..."}],
    model="claude-opus-5-6",
) as stream:
    message = stream.get_final_message()

for block in message.content:
    if block.type == "text":
        print(block.text)
```

The helper is called inside the `with` block. The loop afterwards checks `block.type` and prints only the text blocks.

*Follow-up on the other languages.* TypeScript and Ruby open the stream with `.stream()`, as Python does. TypeScript then uses `stream.finalMessage()`, and Ruby uses `stream.accumulated_message`. Rust names both steps differently: `.create_stream()` starts the stream and `.accumulate()` gathers its events, which yields the same `Message` object as the Rust `client.messages().create()` call. If your Python job moves to async code, the Python SDK supports async streams as well as sync ones.